Suppose a script has managed a Claude Enterprise organization through the Admin API for a long time, and its owner asks when the credential runs out. If the credential is an Enterprise Admin API key, the answer is that it has no expiry. That sets it apart from the token with the `org:admin` scope that Claude Console organizations can use, which is short-lived.